**I want to rank accounts we already track in Common Room by how warm they are. My understanding is that this runs on the Organization object. Correct?**

Yes. In the Common Room plugin's prospect skill, `Organization` is the object type for companies already in the workspace. It adds signal, score, segment, CRM and custom-field filters, none of which exist on `ProspectorCompany`, the type for companies not yet in Common Room.

Prioritizing warm accounts is one of the three uses the skill names for `Organization`. The other two are finding expansion candidates and finding intent within existing pipeline. Net-new lists and territory planning go to `ProspectorCompany` instead.